**Questions and answers: planning spend for a Managed Agents deployment**

*Can a deployment carry a budget?* Yes. In Claude Managed Agents, a deployment's create and update requests take the `budget` object that sessions use. This one sets $20, because amounts are US cents:

```json
{"budget": {"type": "limit", "max_list_cost": {"amount": "2000", "currency": "USD"}}}
```

*Is that $20 a total for the deployment?* No. Every session the deployment starts receives a copy, so ten runs have ten separate $20 caps. Editing the figure affects later sessions and leaves running ones as they are.

*Is the cap a hint to the model?* No, the platform enforces it in dollars on each single session. The advisory kind is the Messages API's task budget, which is denominated in tokens and helps the model self-regulate within one agentic loop. The Messages API has no session budgets, so task budgets are the option there.

*Where can I use it?* Session budgets are a beta feature on every Managed Agents model, reached with the `managed-agents-2026-04-01` beta header. The supported platforms are Claude Platform on AWS, Claude Models on Google Cloud (Anthropic managed) and the Claude API.

*What happens to each run's data?* A session is a stateful resource whose transcript persists until you delete it. Managed Agents, covering `/v1/sessions`, `/v1/agents` and `/v1/environments`, is ineligible for zero data retention (ZDR) unless it is self-hosted under Legacy ZDR. All Managed Agents sub-features are also ineligible for HIPAA.